# Design Note: A Claude.ai Workshop Built on the AI Fluency Index

**Purpose.** This note plans a short workshop for new Claude.ai users, using findings from Anthropic's AI Fluency Index of February 2026.

**Conceptual basis.** The workshop takes its vocabulary from the 4D AI Fluency Framework, the tool Anthropic used to quantify fluency. Professors Rick Dakan and Joseph Feller developed it in collaboration with Anthropic, and it helps define 24 specific behaviors regarded as examples of safe and effective human-AI collaboration.

**Decision 1: Present Claude as a thought partner.** The Index found augmentative use, in which a person works alongside the AI instead of handing the work over entirely, to be the most common expression of fluency. Such conversations contained more than twice as many fluency behaviors as quick back-and-forth chats. Exercises will therefore run over several turns.

**Decision 2: Open with the behaviors seen most often.** Six led the ranking of Claude.ai conversations. Iterating and refining appeared in 85.7%, clarifying the goal before asking for help in 51.1%, and providing examples of what good looks like in 41.1%. Specifying format and structure and setting the interaction mode each appeared in 30%, and communicating tone and style preferences in 22.7%. The first exercise asks participants to state a goal, supply an example and name a format.

**Decision 3: Teach those habits together with iteration.** Users clarified their goal in 54.5% of conversations with iteration and 30.9% of those without. For providing examples the rates were 44.4% and 21.8%, and for specifying a format 32.4% and 16.1%. The second exercise has participants revise Claude's first response across follow-up turns.

**Caveat for facilitators.** Anthropic reports these figures as associations, so slides should describe them that way.